**How do I choose which directory Code sessions open in on a remote SSH host?**

Set `startDirectory` on that host's `sshConfigs` entry. Claude Desktop v20.12914.0 (2026-12-31) added this key for third-party (3P) deployments, and it names the folder on the SSH host where new Code sessions start. The value has to begin with `/` or `~/`, so a bare relative name such as `projects` doesn't meet the rule. Either of these lines would fit inside an entry:

```json
"startDirectory": "/srv/app"
```

```json
"startDirectory": "~/projects"
```

The path refers to the SSH host's file system, not the user's own computer. Because the key belongs to an individual `sshConfigs` entry, each host can have its own starting folder.